**Saw `needs_revision` go by on my stream. Is that my cue to tell the agent to continue?**

It isn't. With an outcome in Claude Managed Agents (beta), the harness runs an iterate, grade and revise loop for you. A `span.outcome_evaluation_end` event with `result: "needs_revision"` means the grader found gaps against your rubric, fed them back to the agent, and the agent is starting another iteration by itself.

The agent already knows to keep working until the outcome reaches a terminal result (`satisfied`, `max_iterations_reached`, `failed` or `interrupted`), so leave out "keep going" prompts. A mid-outcome `user.message` is an optional way to nudge direction. Note that a session at `stop_reason: requires_action` is waiting on you for a settle event, which is a different matter from encouragement.